**`chat-on-message` (Zoom Video SDK for Web)**

`chat-on-message` is the event that the Zoom Video SDK for Web fires when a chat message is received. An app registers for it with `client.on`, and the handler's payload has five fields: `sender`, `receiver`, `message`, `timestamp` and `id`. The sender's name is read as `sender.name`. The event-handling guide in the Zoom plugin for Claude shows this handler, which logs the message and passes the whole payload to an `addChatMessage` function:

```javascript
client.on('chat-on-message', (payload) => {
  const { sender, receiver, message, timestamp, id } = payload;
  
  console.log(`[${sender.name}]: ${message}`);
  addChatMessage(payload);
});
```